**Ways to share a classic Claude project**

*I made a private project on our Enterprise plan and now about thirty people need it. Do I add them one by one, or recreate it as public?*

Neither is necessary. Classic projects on Claude Team and Enterprise plans can be shared three ways: with specific members by email, with many users at once through an email list, or with everyone in the organization. An email list would cover your thirty people in bulk.

Organization-wide sharing can be chosen at creation or later, so as the creator you can make your existing private project visible to the whole organization. The exception: if an Owner or Primary Owner has disabled public projects, organization-wide sharing is unavailable both at creation and afterward.